**Q: Our cloud engineer has plenty of Google Cloud storage permissions. Can she also download the setup file and connect the bucket for Enterprise Frontier Safeguards herself?**

Only if she is also an Organization Admin in the Claude Console. In customer-owned storage for Enterprise Frontier Safeguards (beta) on Google Cloud Storage, the Organization Admin is the person who gets the setup file and connects the bucket. Storage permissions on the project are a different prerequisite.

On Claude Models on Google Cloud (Anthropic managed), the Organization Admin is someone with `roles/claude.admin` on the Google Cloud project whose organization will use this bucket. If that is your platform, check whether your engineer holds `roles/claude.admin` on that project. If she doesn't, pair her with someone who does.